Four USB vendor IDs decide which serial ports count as a possible M5Stack board: `0x1A86` for the CH9102 bridge, `0x10C4` for Silabs CP210x, `0x0403` for FTDI, and `0x303A` for the native USB-JTAG interface of the ESP32-S3. After filtering on them, an esptool probe confirms the chip. Whether the port appears as `COMx` (Windows), `/dev/cu.usbmodem*` (macOS) or `/dev/ttyACM*`/`ttyUSB*` (Linux) is hidden behind pyserial. This work is the Detect stage, carried out by `detect.py` in the m5-onboard skill of Anthropic's cwc-makers plugin.